Task budgets carry the same status wherever they are offered: beta, on a subset of models. The feature lets a Messages API request state an advisory token total for an agentic loop. It is available on the Claude API, Claude Platform on AWS, Claude Models on Google Cloud (Anthropic managed and Google managed) and Microsoft Foundry (hosted on Anthropic or on Azure). Supported models differ among these platforms, and the `task-budgets-2026-03-13` beta header is required.